Kwame maintains a spreadsheet of assistant tools approved for his engineering group. One column reads "signed: yes", filled in whenever a download page displays a badge.

For local Model Context Protocol (MCP) servers, noting that a signature exists is weaker than checking it. The optional stronger step is to verify signatures and build attestations, for example with Sigstore tooling or the registry's own attestation verification. The same reasoning covers the SBOM (software bill of materials), the record of what is inside an artifact. Rather than trusting the published one, Kwame can generate his own from the artifact, for example with Syft or Trivy.

He can also look at when verification happens. Some registries and runtimes, though not all, can verify signatures at launch time rather than only at install, which turns provenance from a one-time check into a standing one.